**Agent Battle for participants: questions and answers**

**What is it?** Agent Battle is a hands-on workshop lasting 45 minutes, kept in Anthropic's `anthropics/cwc-workshops` GitHub repository, and its subject is Claude Managed Agents. You set an agent's model, system prompt, skills and MCP tools; Anthropic's cloud then runs it, and it drives a Minecraft bot on your machine over MCP. It is an unmaintained workshop demo and not an official Minecraft event.

**How is the winner decided?** The most diamonds wins, ties go to the fewest tokens, and your best single run is the one that counts. For prizes, the top three are verified with `harness/verify.py` by replaying their run logs against their claimed scores. The final standings are the JSON that the host gets from **Download backup** in the admin panel.

**What do I have to configure?** The host has already committed `EVENT_URL`, `LEADERBOARD_KEY` and `MC_SEED` (any number, identical for everyone) to `.env.event` in the public repo. After cloning, you export three variables:

```bash
export ANTHROPIC_API_KEY="sk-ant-..."
export PARTICIPANT="<your-unique-name>"
export MINECRAFT_EULA=accept
```

The last line declares that you have read the Minecraft EULA and agree to it.

**Do I need a tunnel?** No. Your bot connects outbound to the event server, so nothing on your laptop is exposed. According to the presenter runbook, `HOST.md`, this is why the event works on venue wifi.

**What if I am stuck, or missing from the leaderboard?** Type `/cwc-fix` in Claude Code; a dead bot or a wrong `PARTICIPANT` name is the usual reason for a missing row. A disconnected bot comes back automatically, but after more than 1 minute down you run `./setup.sh --restart`.